HTTP 200 with the body `ok` goes back to Zoom only after a regular webhook event has passed signature verification and been written to a durable queue, in the pattern from the partner-built Zoom plugin for Claude. An event whose signature does not verify gets HTTP 401 and `invalid_signature` and is never queued. The queue write is an `enqueue` function supplied as an argument to the Express handler:

```ts
export async function handleWebhook(req: Request, res: Response, secret: string, enqueue: (e: any) => Promise<void>)
```

That handler, `handleWebhook`, is the plugin's webhook ingress skeleton.